**The Artifact tool with telemetry disabled**

The Artifact tool in Claude Code 2.1.295 (October 8, 2026) changed its permission prompts for installs with telemetry disabled. Those installs moved to the same five questions that other installs get, instead of being asked before each read of someone else's artifact and each data edit. Routine runs were aligned as well: scheduled runs and Run now runs on these installs began to publish new private artifacts, and update the user's own, without asking.